After a weekend hackathon, a team's prototype for posting to Zoom chat has been approved for real use. Amara, reviewing the code, notices that each user's credential is saved in the browser and asks whether that can stay as it is.

The Zoom plugin's Team Chat OAuth setup example, part of the anthropics/knowledge-work-plugins repository, gives different answers for the two stages. In the last step of its in-app OAuth flow for the Zoom Team Chat API, the callback page stores the token in app storage and redirects back to the app. For a demo, the suggested storage is localStorage. For production, it is a server session or a database.

The prototype's choice therefore matched the demo suggestion, and going to production means moving the token to a server session or database. The example's flow summary also says that tokens are stored per user.